Giving a Zoom Phone user a number or taking one away, assigning, changing or removing that user's calling plan, and editing the user's profile or profile settings are all operations with Zoom APIs. So are "Add a user's shared access setting", "Update a user's shared access setting" and "Delete a user's shared access setting". In the classic scopes reference of the Zoom plugin for Claude, kept in anthropics/knowledge-work-plugins, every one of these is associated with the classic OAuth scope `phone:write`.